**Claude Platform 101**

Claude Platform 101 is a Claude Academy course that teaches developers to build on the Claude Platform from the ground up. It runs about 1.5 hours and includes one quiz. The course suits people who have made a few API calls as well as people who have only used Claude through a chat window. Learners need no prior experience with agents or with building on large language models (LLMs), although they should be comfortable reading and writing code in at least one language and have basic command-line familiarity.